Exit code 137 took on a specific meaning in Claude Desktop v18.19841.1 (2026-12-01) for SSH sessions behind an organization's launcher that stays running. Once Claude Code was running, the app counted the launcher's exit code 137 as a kill of Claude Code. It then usually restarted Claude Code and continued the turn. The launcher shouldn't exit with 137 for any other reason.